Code review sometimes turns up a `new Promise()` built around `.on()` listeners, written so that a function can wait for a streamed Claude API response. In the Anthropic TypeScript SDK that wrapper is unnecessary and should be avoided. The stream object already has a method that deals with a stream completing, failing or being aborted, and it delivers the full `Anthropic.Message`. The method is `finalMessage()`, and it works alongside listeners:

```typescript
stream.on("text", (delta) => process.stdout.write(delta));
const message = await stream.finalMessage();
```

Here `stream` is the object returned by `client.messages.stream()`.